Knitters ask a yarn shop's Ruby chatbot about patterns, which a search tool pulls in full. The developer wants to touch each result before Claude sees it, and has been hunting for an "after the tool ran" callback.

The tool runner in the Ruby SDK for the Claude API (beta) has no hook that returns tool results. The runner, which executes tools and manages the conversation, appends the results to its own message list. Once `runner.next_message` returns, they are the last entry in `runner.params[:messages]`, and that entry can be edited in place.

```ruby
message = runner.next_message
results = runner.params[:messages].last

if results && results[:role] == :user && results[:content].is_a?(Array)
  results[:content].each do |block|
    block[:cache_control] = {type: "ephemeral"} if block[:type] == :tool_result
  end
end
```

Timing matters here. Make the edit, in this case a `cache_control` field that enables prompt caching, before the next request sends the results to Claude.